**`terraform destroy` finished without errors, so my memory store and its documents are gone. Or are they? A colleague archived the store earlier.**

They still exist. Once someone archives a memory store, the Anthropic Terraform provider stops managing that `anthropic_beta_memory_store`. A later `terraform destroy` reports success while the archived store, and whatever documents remain in it, stay where they are.

Removing them takes two API steps outside Terraform. First list memory stores with `include_archived` and note the archived store's ID. Then delete the store by that ID through the API.